A fleet-dispatch tool uses the Claude API to draft route briefings, and its team hesitates to throw out any speed idea. Their list of maybes keeps growing.

The statuses of a measured latency search, in which each change is measured once against the current setup, give them a firm test. A change is "dropped" in any of three cases:

- It fails the quality bar, the level that results must clear on the eval, by more than the noise.
- It fails the limit on the second wait, a wait other than the chosen metric, by more than the noise.
- It made what it targets measurably worse.

The noise condition matters. A change whose quality is within the noise of the bar is "can't tell" and stays in play if its point estimate is favorable. A change meant to shorten briefing time that measurably lengthened it is dropped, with a one-line reason.